A single PDF can bring together data from ads, Google Search Console and Google Analytics 4 (GA4), and whoever reads it does so without an account. One sentence from the user is all the request that is described. This reporting function is claimed under the heading "Writes the report from one sentence" in the Claude marketplace listing for the Opus Growth plugin.